Admin API keys work with the Anthropic APIs that manage and report on an organization, including the Admin API and the Compliance API. They can't call Claude, which makes them the wrong credential for sending a message. Their counterpart, the Developer API key, works with the APIs that do call Claude, such as Messages, Files and Managed Agents. Each of the two kinds is named after its main job.